Telling Claude Sonnet 5.5 the precise name it should have used is usually enough to get a corrected tool call one turn later. If the model sends `bash` for a tool declared as `Bash`, the application can reply that the expected name is `Bash`, delivering that message in a `tool_result` marked `is_error: true`. The alternative skips the round trip: when only one declared name could be meant, the application runs the call despite the mismatched case.